While handing a project to a teammate, a web developer asks Claude to copy several files from her working folder to the team's SharePoint library. Most arrive, but `.env` is refused.

Claude Desktop does this on purpose. In version 19.9903.0 or later, the local Microsoft 365 connector can save a device file to SharePoint or OneDrive when Claude gives its path to `sharepoint_upload_file` or `sharepoint_update_file`. On that route, Claude Desktop won't send a file whose name marks it as a credential file, and `.env` is one. It equally refuses any file covered by a `Read` deny rule.

She shouldn't treat the refusal as a guarantee that the values can never reach SharePoint. The check applies only to saving by path. Content that Claude has already read can still be placed directly into the tool call.